Amara is setting up a Zoom app so that her team can work with whiteboards through Claude, and she has reached the question of permissions. She needs the exact names that the whiteboard server itself says it supports.

The Zoom plugin, a partner-built plugin in Anthropic's knowledge-work-plugins repository, records them in its Whiteboard MCP tools reference. According to that reference, the protected-resource metadata for Zoom Whiteboard MCP advertised three scopes, which are named permissions:

```
whiteboard:write:whiteboard
whiteboard:read:list_whiteboards
whiteboard:read:whiteboard
```

One of the three is a write scope and two are read scopes. The Zoom plugin presents them as the supported scope families advertised by Whiteboard MCP, so the list reports what the server's metadata announced. Amara can copy the three strings exactly as written when she compares them with her app's configuration.